**I'm about to add the GitBook plugin from the Claude Marketplace. What actually comes with it? I assumed it was just a connector.**

It contains more than a connector. The GitBook plugin does include one, named Gitbook, which connects to `mcp.gitbook.com`, and it also brings seven skills:

- `build-integration`
- `configure-site`
- `cr-create`
- `cr-review`
- `document-code-change`
- `write-docs`
- `write-openapi`

Between them, the skills handle building GitBook integrations, setting up and maintaining sites, authoring and reviewing change requests, documenting changes in a product's code, writing pages, and producing OpenAPI reference documentation.